**Oral exam transcript: the disabled MCP connector**

*Examiner:* Claude Managed Agents, in beta, lets agents call tools on Model Context Protocol (MCP) servers. Who can disable that for a whole organization?

*Candidate:* An organization admin, from the Claude Console. The setting isn't offered on Amazon Bedrock.

*Examiner:* The admin disables it. My agent declares two MCP servers, and I ask for a new session.

*Candidate:* The creation request fails, because the agent has MCP servers.

*Examiner:* What about the session I opened an hour earlier?

*Candidate:* It continues, minus its MCP tools. When each turn begins, it emits one `mcp_connection_failed_error` per server, so two per turn for your agent.

*Examiner:* Could I attach a server to an existing session through an update instead?

*Candidate:* No. An update that adds an MCP server fails too. The other operation that fails is validating an MCP OAuth credential kept in a vault, which is where credentials are registered.

*Examiner:* Does `mcp_connection_failed_error` prove that the admin flipped the setting?

*Candidate:* Not alone. That `session.error` type also covers a server that can't be reached: network errors, timeouts, and HTTP failures that aren't about authentication.

*Examiner:* And an OAuth token that won't refresh?

*Candidate:* That belongs to the other type, `mcp_authentication_failed_error`. So does a vault credential that the server rejects, and so does a server that requires authentication when no matching credential was configured.